**Q: Which classes do I need in Python to log each tool call's name and arguments, plus the final answer?**

Three classes, all imported from `claude_agent_sdk`: `AssistantMessage`, `ToolUseBlock` and `ResultMessage`. While iterating over `query` in the Python Claude Agent SDK, check `isinstance(message, AssistantMessage)` and loop over `message.content`. For each `ToolUseBlock`, read `block.name` and `block.input`. The final answer is `message.result` on a `ResultMessage` whose `subtype` is `"success"`.

```python
from claude_agent_sdk import query, AssistantMessage, ResultMessage, ToolUseBlock

async def run(prompt, options):
    async for message in query(prompt=prompt, options=options):
        if isinstance(message, AssistantMessage):
            for block in message.content:
                if isinstance(block, ToolUseBlock):
                    print(f"[tool call] {block.name}({block.input})")
        elif isinstance(message, ResultMessage) and message.subtype == "success":
            print(f"Q: {prompt}\nA: {message.result}\n")
```

Here `options` is a `ClaudeAgentOptions` object. This loop prints only successful results, and a single-shot `query()` raises after yielding an error result.